**Workflow run ended, but the agent never followed up and the session is at its budget**

*I see `workflow_run.status_ended`, then silence. The session had already idled with `budget_reached`. Will the agent wake up eventually?*

Not by waiting. In Claude Managed Agents (beta), the agent normally takes a turn on a dynamic workflow run's ending notice, the off-stream message telling it that the run is over. When the run ends while the session is paused at its budget, that turn is held back. The agent gets it only after you raise the budget or remove it.

Handle `budget_reached` in your client code, because a loop that only waits for an `end_turn` idle will keep waiting. If you raise the budget, remember that its amount is in cents: "500" is $5.